**Decision guide: should a new project start on Claude Opus 5?**

A team already knows Claude Opus 5 and is about to begin a new application. Work through these questions before choosing `claude-opus-5` out of habit.

**Is it the current Opus model?** No. Released July 24, 2026, it remains available with the status Active (legacy). Claude Opus 5.6 is now current, and existing users are encouraged to consider migrating.

**What is the cost baseline?** Claude Opus 5 bills $5 per million input tokens and $25 per million output tokens. Work sent through the Batch API gets 50% off both.

**How recent must the model's knowledge be?** Claude Opus 5 has a reliable knowledge cutoff of May 2026, meaning that its knowledge is most extensive and reliable through that date. Its training data cutoff is also May 2026.

**Which non-Opus models are current?**

| Model | Input / output per MTok | Adaptive thinking | Default effort | Knowledge cutoff |
| :-- | :-- | :-- | :-- | :-- |
| Claude Fable 5.2 | $8 / $40 | Always on | `high` | Jun 2026 |
| Claude Sonnet 5.6 | $2 / $10 | Always on | `medium` | Oct 2026 |
| Claude Haiku 5.5 | From $0.10 / $0.50 | Yes | `medium` | Jun 2026 |

With adaptive thinking, the model decides how much to think, steered by the effort parameter.

**Reading the result.** If the lowest listed price matters most, Claude Haiku 5.5 has it. Among these three, Claude Sonnet 5.6 has the latest cutoff. Claude Fable 5.2 is the only one priced above Claude Opus 5. Size limits will not break a tie, because all three have a 1M context window and 128K max output.